**Token use when many agents share a job**

Token consumption in a multi-agent run comes from all the agents involved, not from one of them alone. That is the reason to set a budget on the session whenever a Claude Managed Agents job (Managed Agents is in beta) runs as dynamic workflows, the arrangement where a job is split into pieces handled by many agents in phases. Budget amounts are given in cents, so $5 is written "500".